Writing the design down first and only then having AI rebuild the app is the order of work in one Claude Academy exercise. Learners take their clinic app, set out its user flows, its information hierarchy and its interaction patterns in a design spec, and use that spec as the target for an AI rebuild. These steps open the exercise in the "AI Fluency for Builders" course called The Clinic Wait Time Project, Part 3.